**Why run Claude without the Skill being built?**

Seeing where Claude falls short unaided tells an author what an Agent Skill has to fix, and measuring unaided performance gives a reference point for judging the Skill afterward. Failures and missing context recorded on representative tasks become the gaps, and three scenarios are written to test them. The no-Skill measurement becomes the baseline that subsequent runs are held against. Both uses belong to evaluation-driven development.